**Which side is usually broken when members finish the login page without trouble but the connector behind our Claude Enterprise MCP tunnel never connects? And how do I prove the fix worked?**

The usual cause is a token endpoint that Claude can't reach, so send the token exchange through the tunnel:

1. Add a route that takes the authorization server through the tunnel.
2. With an Owner, set the Tunnel OAuth configuration so that **Token endpoint**, and any **Registration endpoint**, uses the route's tunnel hostname.
3. Watch the proxy's log during a sign-in. It should show the token request arriving and the authorization server answering it.

Warn your members beforehand, since they have to connect again after these changes.